**I got a 403 back when trying to revoke a Claude API key. The status alone doesn't tell me much. Where do I look for the actual reason?**

Read `error.details.error_code` in the response body. That nested field holds the specific error code for the Claude API's Revoke API Key endpoint, the beta organization call `POST /v1/organizations/api_keys/{api_key_id}/revoke`. The endpoint's two specific codes, `api_key_requester_unconfirmed` and `sandbox_egress_restricted`, both come with HTTP status 403, so the status can't distinguish them and the field can. To reach it, parse the body, open the `error` object, then `details`, then `error_code`. The endpoint can also return the general HTTP errors that apply to any method.